While debugging a connection, a site reliability engineer tries to look up the full address and header key of a company-supplied MCP server in Claude Code. The output shows only `https://mcp.example.com/…` and a header name with no value. He concludes that the key is hidden from users and suggests storing a more powerful one there.

The shortened display is normal for servers provided through `managedMcpServers`, a managed setting in Claude Code v2.1.259 or later. Both `claude mcp get` and `/mcp` reduce the URL to its host, and `claude mcp get` lists header names without their values.

His conclusion is wrong, though. Anyone who can read the managed settings on the machine, including the user, can read the header value. The entry should carry a credential issued for that whole audience, or leave `headers` out so that each user signs in with OAuth.